An executive summary, the patterns behind top performing campaigns, the root causes behind underperformers, and strategic recommendations for Q4 all call for written explanation in addition to spreadsheet figures. When Claude analyzed Q3 marketing data in the Claude Academy campaign example, it covered those four topics in a Word document of 10-15 pages. The recommendations in that Word analysis took the form of a Q4 action plan.